A Data Subject Access Request (DSAR) contains personally identifiable information about the person who is its subject, so three precautions apply before it is pasted in. Unneeded material, for example ID attachments and unrelated email threads, should be redacted. The subject's name should stay out of filenames. The session and the output storage should be confirmed to meet the user's data-handling requirements. Anthropic's privacy-legal plugin gives these warnings at the start of its dsar-response skill.